**A Claude Code subagent ran for ages and made dozens of tool calls, but `total_tokens` on its completion event looks small. Isn't that supposed to be the total for the run?**

No. Despite the name, `total_tokens` on the `claude_code.subagent_completed` OpenTelemetry event is not summed across the run. It is the token footprint of the subagent's final API request alone: that request's input, cache creation, cache read, and output tokens. Read it as roughly the size of the subagent's context when it finished.

Earlier requests in the run aren't counted in it. To get subagent token consumption, query the token counter metric filtered to `query_source` `"subagent"`, remembering that this category also counts requests from agent-based hooks.